**Q: What string do I pass as the model for Claude Sonnet 5.6? I can't find the dated version to pin.**

There is no dated version to find. The Claude Sonnet 5.6 model ID is `claude-sonnet-5-6`, and that ID is fixed: it has no date suffix and no separate alias. If you are used to IDs like `claude-sonnet-4-20250514` for Claude Sonnet 4, leave the date off here.

The same `claude-sonnet-5-6` string works on these platforms:

* Claude API
* Claude Platform on AWS
* Claude Models on Google Cloud (Anthropic managed)
* Claude Models on Google Cloud (Google managed)
* Microsoft Foundry

Amazon Bedrock differs, because its `bedrock-runtime` endpoint uses `global.anthropic.claude-sonnet-5-6`.